**Q: After installing the MCP Inspector I noticed a command called `mcpdo`. Is that a fourth mode? Which flag on `mcp-inspector` starts it?**

No flag starts it, because it isn't a mode. The MCP Inspector package installs two separate bins. One is `mcp-inspector`, the launcher that chooses among the web, CLI and TUI clients through `--web`, `--cli` and `--tui`. The other is `mcpdo`, the connection client, which is experimental. You can't reach `mcpdo` through the `mcp-inspector` launcher, and `mcpdo` takes no mode flag, so you run it as its own command and leave `--web`, `--cli` and `--tui` off.